Before comparing Claude models for a knitting-pattern explainer, a developer swept the inherited prompt for dated instructions. A teammate now argues that the sweep has surely revived every cheap setting, so no later re-test is needed.

The evidence supports less than that. In an earlier cost-reduction program, cells (model-and-effort pairs) that ran with an audited prompt scored far above cells where only the model had been swapped, on the same eval. That pattern suggests that a mechanical audit done before the grid search recovers much of the quality gap. It is suggestive, however, and not a measurement of whether the audit alone rescues the particular cheaper cell tested after prompt tuning. The measured rescue, 0.64 to 0.98, came from a later transcript-driven cleanup.

The team should keep the re-test: one cell, either one effort notch lower or one tier lower, scored on its own eval.